One site keeps reposting stale vacancies, so the developer of a job-listing digest blocks `www.example.com`. Next morning the digest still includes pages from `example.com` and `jobs.example.com`.

Claude Managed Agents gives `www.` no special meaning in `allowed_domains` or `blocked_domains`: it is an ordinary subdomain. An entry covers itself and everything beneath it, but never its parent or its siblings. For instance, `docs.example.com` matches neither `example.com` nor `api.example.com`, and `www.example.com` is just as narrow.

Listing the bare domain covers `example.com`, `www.example.com` and the other subdomains at once:

```json
{
  "type": "web_search",
  "name": "web_search",
  "enabled": true,
  "blocked_domains": ["example.com"]
}
```

The `web_fetch` tool keeps a separate list, so the same bare domain goes on its entry too if the agent should not open those pages.